**Q: Experienced Terraform user here. My understanding is that a Bedrock memory store's `backend` is fixed for good. Do I have that right, and what's inside it?**

You do. In the `anthropic_beta_bedrock_memory_store` data source of the Anthropic Terraform provider (public beta), `backend` is a read-only attribute that says where the store's memories are kept, and it never changes. The store itself is a named container for agent memories on Amazon Bedrock.

There is little inside it. The only nested attribute of `backend` is `managed`, and the data source's schema lists no fields for `backend.managed`.